**Q: I expected to hand-roll certificates for my Claude Platform MCP tunnel. A colleague says the setup container does it. Who's right?**

Your colleague is right if you use programmatic access, which is the recommended way for the host to authenticate to the Tunnels API. In that mode the setup component signs in through Workload Identity Federation and handles three jobs: it fetches the tunnel token, generates a CA and a server certificate, and registers that CA with Anthropic.

The condition is that the host must have an OIDC identity provider. A cloud VM metadata server or SPIFFE are examples. A host with no such provider can't take this path and has to use the manual flow, where you do generate the CA and server certificate yourself. MCP tunnels on Claude Platform are in research preview.